Images measuring as much as 2,576 pixels along their longer side could be sent to Claude Opus 4.8 from its May 28, 2026 launch, matching what Claude Opus 4.7 accepted. This capability is called high-resolution image input. On the same date, three other Claude Platform features began working with `claude-opus-4-8`: computer use, the advisor tool, and task budgets.